**Opus 4.7 on Azure-hosted Foundry: can it compact in the background?**

It isn't listed. Microsoft Foundry (hosted on Azure) has the shortest list of any platform for background compaction, the beta Messages API feature (header `compact-2026-09-04`) that builds a summary while the conversation goes on. Its seven models are Claude Opus 5.5, Opus 5 and Opus 4.8, Claude Sonnet 5.6, Sonnet 5.5 and Sonnet 5, and Claude Haiku 5.5. Missing along with Claude Opus 4.7 are Opus 5.6, Opus 4.6, Sonnet 4.6 and every Fable and Mythos model. Microsoft Foundry (hosted on Anthropic) has a longer list that does include Claude Opus 4.7.